Google access tokens are the credential for Claude Models on Google Cloud (Anthropic managed), the Anthropic-operated Claude API reached through a Google Cloud project. The platform's SDK clients, which are in beta, obtain the token from Application Default Credentials, so application code supplies no Anthropic API key. The TypeScript client below takes its project and workspace ID from the environment and no key argument. A key could not be issued anyway, because the Claude Console can't create one for this platform's organization.

```typescript
import { AnthropicGoogleCloud } from "@anthropic-ai/google-cloud-sdk";

const client = new AnthropicGoogleCloud();
```